**Reference: the Fulfil connector's tools**

Fulfil is an ERP (enterprise resource planning system) for growing e-commerce brands, and its connector lets Claude work from the records kept there. By Fulfil's own account in its listing, one system holds orders from Shopify, marketplaces, wholesale and retail, along with inventory across warehouses, fulfillment, EDI (electronic data interchange), purchasing and accounting. Fulfil says this makes the operational record and the financial record the same record.

The connector provides 15 tools, shown here in alphabetical order:

1. `discover_tables`
2. `execute_report`
3. `fetch`
4. `get_model_jsonrpc_api_docs`
5. `get_model_rest_api_docs`
6. `get_model_schema`
7. `get_report_page`
8. `get_report_schema`
9. `get_table_schema`
10. `list_models`
11. `list_reports`
12. `query_data_warehouse`
13. `rpc`
14. `search`
15. `search_fulfil_docs`

Four of the names contain the word "report": `execute_report`, `get_report_page`, `get_report_schema` and `list_reports`. Reporting is one of the capabilities that the listing describes. Claude is able to run any report built into Fulfil, and when the output is long it can page through the results. The illustration given is an inventory valuation report run as of month end, followed by a summary of the biggest movers.